To test a thrift-store pricing helper, a developer has begun sketching a little sign-in program whose only job is to produce a Microsoft identity token she can paste into a request. An existing command does that job.

Claude in Microsoft Foundry, which serves Claude models through Azure-native endpoints, accepts Microsoft Entra ID authentication. The Azure CLI gets Entra ID tokens with this command:

```bash
az account get-access-token
```

She installs the Azure CLI, uses that command for her tokens, and drops the home-made program.

The Azure CLI is an optional prerequisite for Claude in Microsoft Foundry. An active Azure subscription, access to the Foundry portal, and an Azure role-based access control (RBAC) role for the Foundry resource are the required ones. A teammate who never fetches tokens this way can leave the CLI uninstalled.